Developers writing hook implementations with the Claude Agent SDK for Python once had to work with untyped dicts, and some hook input fields were missing. Precise type information came with SDK release 0.2.166, which supplied the absent input fields and introduced typed output classes. The release listed this change under the name hook-specific output types.